Running long refactors in auto mode, Kwame keeps seeing a notice about billed requests. The wording recently changed to mention a future release, and he wants to know whether his unattended runs will be affected.

The notice concerns Claude Code's auto mode falling back to billed classifier requests to check actions. Claude Code 2.1.327 (November 17, 2026) changed the notice to say that an upcoming release removes the fallback. After that removal, each action the fallback would have checked will be asked about or denied.

What 2.1.327 changed was the notice; the removal itself was announced for a later release. For Kwame, seeing the notice means his sessions use the fallback. He should plan for those actions to produce a question or a denial once it is gone, which matters for runs he leaves alone.